**Worked Example: Two Files and a Total That Is Too High, Using Supersql**

Supersql is a plugin in the Claude marketplace (claude.com/marketplace/plugins/supersql), described in its listing as a SQL client and database client for Postgres and SQLite files on a Mac. Its Supersql connector connects to mcp.supersql.app. This hypothetical example follows one job through three of its skills.

An analyst has a messy CSV of orders and an Excel sheet of customers, and wants an order total for each customer.

**Step 1: Clean the CSV.** The `supersql-cleaning-files` skill cleans messy CSV, Excel and Parquet files with DuckDB SQL. Following its sequence, the orders file is first read as text and its bad values are found. Values are then cast and trimmed, duplicates are removed, and the cleaned file is saved.

**Step 2: Query and join.** The `supersql-data-files` skill covers asking CSV, Excel, Parquet and JSON files questions in SQL. The analyst adds each file and looks at its columns. Joining two files is part of the skill, so orders and customers can be combined to answer the question. The result can be obtained as another kind of file.

**Step 3: Check the result.** Suppose the total is higher than the figure in the analyst's spreadsheet. Totals that are too high fall under `supersql-check-numbers`, which covers finding the cause of wrong numbers in a few queries. One cause it names is a join that repeats rows, which makes the join from step 2 worth examining. The same skill handles missing rows, two reports that disagree, and a dashboard that does not match Stripe or the spreadsheet.